A fitness coach runs live classes through a web app that her nephew Tomás built. When a student's Wi-Fi drops or the host ends the class, the screen just sits there, and nobody knows whether the call is still alive.

Tomás built it on the Zoom Video SDK for Web, so he needs a listener for `connection-change`, the Session-category event that fires when the connection state changes. The event-handling guide in the partner-built Zoom plugin (in Anthropic's knowledge-work-plugins repository) says to always handle this event, because it is essential for detecting disconnects. Its payload carries a `state` and a `reason`, and the guide's example branches on `'Connected'`, `'Reconnecting'`, `'Closed'` and `'Fail'`. The two cases that address the coach's complaint look like this:

```javascript
client.on('connection-change', (payload) => {
  const { state, reason } = payload;
  switch (state) {
    case 'Reconnecting':
      showReconnectingUI();
      break;
    case 'Closed':
      handleDisconnect(reason);
      break;
  }
});
```